A translation bureau passes its Claude costs on to clients, job by job. Translators already see a live count of reasoning tokens while Claude Opus 5.6 works through a tricky passage, and the bookkeeper proposes copying the final figure from that display onto each invoice.

That figure is the wrong input for accounting. It is built from `estimated_tokens`, a field that the Claude API adds to streamed `thinking_delta` events when a request sends the `thinking-token-count-2026-05-13` beta header. Each value is an approximate number of reasoning tokens since the last estimate, meant for showing progress during thinking, and the sum is not the billed count.

The invoice code should take billed tokens from `usage`. Measuring the visible summary text would be wrong as well, since output tokens count the full thinking and not the summary. The live count can stay on screen as a progress indicator.